While chasing an intermittent bug, Noah wants to leave a terminal open and watch messages scroll in from his Model Context Protocol (MCP) server. He tries `--method logging/tail` in the MCP Inspector CLI, and the command is rejected.

His server is not at fault. Each MCP Inspector CLI run connects, invokes one request, prints the result and exits, and a process that exits can't hold a stream open. For that reason the CLI rejects stream-only and session-only methods, `logging/tail` and `events/stream` among them.

For events, the CLI supports a one-shot request, a single poll of one event type:

```bash
mcp-inspector --cli node build/index.js --method events/poll --event-name <name>
```

For flows that span one session, such as tasks, subscriptions or elicitation, the mcpdo connection client connects once and keeps the connection open between commands.